# Briefing: What Anthropic's Legal Team Puts Into Skills

Three of the workflows in Anthropic's guide "How Anthropic's Legal team uses Claude" rely on skills. In these workflows a skill captures material such as the team's guidance, format, or list of concerns, and Claude applies it to a new piece of work.

**Marketing drafts.** The skill behind the Marketing Material Self-Review Tool holds the legal team's historical guidance and review framework. Go-to-market employees paste a draft into a Claude Project, where Claude analyzes it with that skill before the content goes to Legal for final review. The marketer sees flagged issues, for instance overstated claims, statistical accuracy problems, or publicity rights concerns. Every issue carries a low, medium, or high risk label, and suggested fixes arrive ahead of any formal review ticket.

**Privacy impact assessments (PIAs).** Anthropic says that writing PIAs from scratch was tedious, even when assessments followed similar patterns. The team's Skill for this work records the company's format and the issues to look for in each new assessment. It is paired with MCP servers, which connect Claude to a Google Drive folder of prior PIAs.

**Contracts.** For redlining, the review and markup of agreements, the team writes skills that streamline review of particular document types. NDAs (non-disclosure agreements) and third-party vendor agreements are the examples that Anthropic gives. The company reports that the redlining workflow has cut the work from hours to minutes per agreement.